**Troubleshooting: a number on a Claude Data dashboard looks wrong**

These checks apply to dashboards in Claude Data (Pro, Max, Ultra, Team, and Enterprise plans).

**The chart may count the wrong thing.** Claude writes a query for each chart and runs it against the data source. Open the chart's query to see how Claude got the number, and tell Claude what to change if it isn't counting what you meant. For later requests, say what you want to know and name the table or app that holds the data. "How do this month's signups by channel compare with last month's?" works better than "a signups chart."

**The data may be older than expected.** Each chart shows when its data was last refreshed. Claude refreshes a dashboard when someone opens it and the data is due for a refresh, not on a schedule. **Refresh data** intelligently re-queries based on a specified interval and user access patterns.

**The query may not be the official one.** Certified queries (beta) are the ones your data team has approved, and Claude can reuse them in new dashboards. Charts built on them carry a badge. Click a number or open the data sidebar to check it.

**A recent change may be the cause.** Open the dashboard's version history and select an earlier version. The preview is read-only and changes nothing. Clicking "Restore" returns the dashboard to that version for everyone who opens it and adds the restore as its own history entry. View-only access permits neither editing nor restoring.